# Preflight Checklist Before Clicking Finish Setup for Enterprise Frontier Safeguards

Tick every item before anyone answers the setup prompts. The list is for companies approved for Enterprise Frontier Safeguards (EFS, in beta) on Claude Platform.

- [ ] **We know where to begin.** Go to portal.anthropic.com, the Verification Portal, and open **Enterprise Frontier Safeguards** under **Programs**. The setup button's label varies; **Finish setup** is one example.
- [ ] **Each organization has a use written beside it.** The prompts ask for internal use or customer use, and the answer has to reflect how the organization is really used.
- [ ] **Each organization has a PHI answer.** The prompts also ask whether it processes PHI (protected health information).
- [ ] **We listed the organizations that will use EFS.** None of them can use it before being linked to the company in the portal. If the prompts leave out one that we need and give no reason, we contact support.
- [ ] **We reviewed the steps that we can't reverse ourselves.** These are linking an organization, selecting **Customer use**, and accepting the terms. Before accepting, we find out what getting access changes for the linked organizations.
- [ ] **We know which organizations should get the data retention exemption.** It lets an organization that already has Legacy zero data retention use supported Covered Models (models that require data retention) under that setting. It goes to eligible organizations that we mark **Internal use**; those with HIPAA readiness turned on aren't covered.

**On other platforms:** for Claude Platform on AWS and Claude Models on Google Cloud (Anthropic managed), the portal has no question about use. The company asks its account team or support to set internal use or customer use, and an eligible organization gets the exemption once it's set to internal use.